# Decision guide: changing tools or credentials in the On-Call Kit

Anthropic's On-Call Kit (anthropics/oncall-kit) keeps its tool connections in `STACK.md`, a map that binds each capability (a role such as `metrics`, `logs` or `pager`) to a connected tool. The cases below follow from that file's template.

**Is the team replacing one vendor with another, such as PagerDuty with Opsgenie?** No skill needs editing. Skills, the markdown files that instruct Claude on a job, mention only capabilities, and vendor names appear solely in `STACK.md`. Because the connection has changed, regenerate `STACK.md`, which `oncall-setup` builds in Phase 0 (Discover) from `templates/STACK.md`.

**Does someone want to give a binding write access to a monitored system?** The kit does not support that. Every binding is read-only, apart from the alert-editor exception described below.

**Does the team need pages to be sent?** That is allowed. A page sent via the `pager` capability is the only outbound action that a binding may carry.

**Should the `metrics`/alerting binding be able to create rules?** Only under the opt-in alert-editor extension, the sole permitted exception to the read-only posture. The opt-in has to be recorded in `ONCALL.md`, and the rule-creation credential must be additive-only. `STACK.md` then documents the decision in this placeholder:

```
{{not opted in / opted in on {{date}}, credential: {{name}}}}
```

A team that has opted in therefore has the date of the opt-in and the credential's name in `STACK.md`, while a team that has not shows "not opted in".